Inside `input_transformations`, the Claude Messages API (beta header `thinking-binding-controls-2026-08-01`) writes one entry for each affected thinking block. An entry's `type` is `thinking_dropped` or `thinking_mismatch_allowed`, and its `path` indexes the `messages` array in the form your client submitted it. When the array is `[]`, nothing was dropped and nothing failed the preserved-thinking check, which on models such as Claude Haiku 5.5 matches each replayed block against the history before it.

```json
"input_transformations": [
  {"type": "thinking_dropped", "path": "messages.7.content.0", "reason": "prefix_binding_mismatch"}
]
```